**Q: While fixing a small bug in the Amazon Bedrock edition of Anthropic's Prompt Engineering Interactive Tutorial, I was tempted to run a formatter over all the code. I suspect I should leave that out of the pull request. Am I being too cautious?**

Your instinct matches what the project asks for. The contributing guidelines for the Bedrock edition, kept in the anthropics/courses GitHub repository, tell contributors to focus on the specific change they are contributing. They give the reason in the maintainers' own words: "If you also reformat all the code, it will be hard for us to focus on your change." Send the bug fix by itself, with the rest of the code left as it was formatted.